**Q: Never heard of Agility CMS. What kind of product is it, and who is it meant for?**

Its listing in the Claude marketplace describes Agility CMS as a headless content management system "built for teams that want marketers in control and developers unblocked." That description is the listing's own. The marketplace entry itself is for the Agility CMS MCP server, a connector that gives AI assistants authenticated access to a user's Agility instances. The same two groups, developers and marketers, are the audience for the connector, which lets them model content, author pages, publish updates and manage media through natural language.